**Where contested technical questions in MCP are settled**

When a technical issue in the Model Context Protocol (MCP) project is disputed or cuts across several areas, one role is responsible for the final technical call. That role also keeps protocol evolution restrained and sustainable, guards the vision and design principles, decides governance and policy, plans succession, looks after community health, and speaks for MCP to the outside. Taking part in the group's own meetings and meetups is part of the job. The MCP Contributor Ladder, SEP-2148 (Final, dated 2026-01-15), gives these responsibilities to Core Maintainers.